**Which subsystem made a Claude Code model request**

Even without detailed beta tracing, a `claude_code.llm_request` span in Claude Code tells you where a request came from, in bounded form: values like `agent.builtin.general-purpose` or `repl_main_thread`, dots in place of colons, and `agent.custom` for agents that users named. That always-emitted attribute is `query_source_safe`. Seeing the unbounded source, for instance a subagent's name in `query_source`, or learning whether the response held tool-use blocks through `response.has_tool_call`, depends on the gate `ENABLE_BETA_TRACING_DETAILED`.